**Briefing: How the internal-comms Skill Directs Claude**

**What it is.** internal-comms is a skill for Claude, meaning a folder of instructions and resources that Claude loads dynamically for a specialized task. Its specialty is writing that circulates inside a company. The skill describes itself as a set of resources for producing all kinds of internal communications, using the formats that the user's company likes to use.

**Where it lives.** Anthropic publishes it on GitHub in the repository anthropics/skills. The path to its main file is `skills/internal-comms/SKILL.md`.

**How it works.** Whatever internal communication is wanted, the skill lays out the same sequence of three steps. Claude first works out from the request which type of communication is being asked for. It then loads the appropriate guideline file, which comes from the skill's `examples/` directory. Finally it follows the specific instructions in that file, which govern three things: formatting, tone and content gathering. The detailed direction for a piece of writing thus comes from the guideline file, while `SKILL.md` supplies the route to it.

**What happens when nothing fits.** A request may involve a communication type that doesn't match any existing guideline. For that situation the internal-comms skill instructs Claude to ask for clarification, or for more context about the desired format.